Usage telemetry and error reporting to Anthropic are off from the very first time the standalone Claude Code command-line tool launches under Claude for Government, and they stay off once the user has signed in. An agency reviewer asking whether the tool sends telemetry to Anthropic gets the answer no. The organization's settings keep the two off after sign-in, while the initial shutoff comes from the managed settings that connect Claude Code to Claude for Government.